**"Retired" means a Claude model is gone everywhere, doesn't it? Then why does Opus 4.1 still have a batch price?**

A retired model may still be available on other cloud platforms, and Anthropic's price tables note those exceptions:

- **Claude Opus 4.1:** retired except on Claude Models on Google Cloud (Google managed) and Bedrock
- **Claude Opus 4 and Claude Sonnet 4:** retired except on Claude Models on Google Cloud (Google managed)
- **Claude Sonnet 4.5:** retired except on Amazon Bedrock (`bedrock-runtime`)

Their listed Batch API rates per million tokens are $7.50 input / $37.50 output for Opus 4.1 and Opus 4, and $1.50 / $7.50 for Sonnet 4.5 and Sonnet 4. On those partner-operated platforms the cloud provider invoices you, so check its official pricing.